In the clinical trial protocol skill from Anthropic's `anthropics/life-sciences` repository, the example abbreviation list covers statistical and design vocabulary. ANCOVA is given as Analysis of Covariance and MMRM as Mixed Model for Repeated Measures. ITT means Intent-to-Treat, and PP means Per-Protocol. HR stands for Hazard Ratio, OR for Odds Ratio, and CI for Confidence Interval. PRO is Patient-Reported Outcome, and SoA is Schedule of Activities. The entries sit in Section 10.14 of the skill's Step 4 instructions, which ask Claude for an alphabetical list tailored to the protocol.